Prompt caching reduces what a Claude agent pays for context that repeats from one request to the next. It pairs with a second habit for controlling agent costs: monitoring usage patterns, meaning tracking token consumption to find where optimization is possible. The Claude Console, at `platform.claude.com`, offers usage tracking for the Claude API.